**Q: Are there examples of Claude Code plugins built for people who aren't engineers?**

Anthropic gives one in its May 14, 2026 article on how Claude Code works in large codebases. A large retail organization that Anthropic works with, left unnamed, built a skill connecting Claude to its internal analytics platform. The purpose was to let business analysts pull performance data without leaving their workflow. The retailer distributed the skill as a plugin, which is a single installable package that can bundle skills, hooks and MCP configurations, and it did so before the broad rollout to the business.